**I need to pitch Agent Skills to my lead. What are the main benefits for a Claude-based project?**

Agent Skills, which are packages of instructions, metadata and optional resources that Claude uses when relevant, have three key benefits:

- **Specialization:** You can tailor Claude's capabilities for domain-specific tasks.
- **Less repetition:** You create a Skill once, and Claude uses it automatically afterward.
- **Composition:** Several Skills can be combined to handle complex, multistep tasks.

The third benefit means that a long job does not have to be covered by a single Skill. Separate Skills can each contribute a capability, and those capabilities are composed for the larger task.